Two tunnel clients run side by side for a moment while a Docker Compose host of a Claude Enterprise MCP tunnel moves to a new connect token. The whole sequence belongs in one shell session: storing the token, starting the extra client, and stopping the old one. Room for that extra client exists only if the tunnel is under its tunnel client limit.